# Worked example: juggling several Claude Code sessions

Priya has four Claude Code sessions open in her terminal, each on a different task, and she keeps typing into the wrong one.

**Step 1: make the sessions look different.** In each session she runs the built-in command:

```
/color
```

It changes the color of the prompt input. With 3–5 sessions open, color is enough to tell them apart at a glance.

**Step 2: put useful details on screen.** She then runs:

```
/statusline
```

Claude Code generates a custom status line from her `.zshrc` (a `.bashrc` works as well). Priya chooses to show the directory and the remaining context. The model, the cost or anything else could be shown too.

**Step 3: move one task to the cloud.** The fourth session is a refactor that she does not need to watch. The `&` command sends a session to the cloud, so she uses it there. She also starts an additional session at claude.ai/code, where Claude Code sessions run in the cloud, outside the terminal.

**Step 4: bring the refactor home.** Later she wants to continue that work on her own machine. From the shell she runs:

```
claude --teleport
```

This continues the cloud session locally. Had she already been inside a session, `/teleport` would have done the same job.

By the end, Priya has used `&` for the trip from local to cloud and `--teleport` for the return, while `/color` and `/statusline` keep the local sessions identifiable.